**claude.ai connector tools set to `ask`**

A claude.ai connector tool that an organization has set to `ask` leaves Claude Agent SDK permission evaluation at the ask rules step. Every call to it goes to the `canUseTool` callback, including in `bypassPermissions` mode and when an allow rule matches. The callback receives the reason `Your organization requires approval for this tool`. In `dontAsk` mode, which never prompts, Claude Code denies the call instead.